A media group runs a recipe app and a podcast-search tool under two separate Anthropic organizations, and it would rather not open a second AWS account. Its engineer wonders whether both products can write into one bucket.

They can share the account but not the bucket. With customer-owned storage in Enterprise Frontier Safeguards (EFS), a Claude Platform beta that keeps Sealed Safety Data in your own cloud account, one AWS account may hold several Amazon S3 buckets, even when they belong to different Anthropic organizations. Each organization needs a bucket and a KMS key of its own. Each bucket also needs its own CloudFormation stack or, with Terraform, its own folder. The media group therefore creates two buckets and two keys, deployed from two stacks or two Terraform folders.